Encrypted traffic from Anthropic has to arrive at the proxy in your network before it can reach a private Model Context Protocol (MCP) server. With MCP tunnels on Claude Platform (research preview), it travels over connections that start inside your network and go out to the tunnel edge; they are outbound-only. The piece that initiates them is cloudflared, the open-source connector from Cloudflare, which together with the proxy forms the two-part tunnel stack.